A developer at a toy retailer wants to change how one tool call is handled in the merchant agent from Anthropic's repository anthropics/commerce-agents, and then confirm that the package's tests still pass.

The class to work with is `MerchantToolExecutor`, in `executor.py` of the `merchant_agent` package. It has one handler per tool over the shared frame. The pattern is to subclass it and pass the subclass on as `executor_class`. The same module also holds `build_memory`.

Once the subclass is in place, the package's tests run with this command:

```bash
pytest merchant-agent/core/tests
```

The path points at the tests inside `merchant-agent/core`, the directory that contains the `merchant_agent` package.